**Picture first or words first?**

Words first. If your code appends the captured screen to a user message and adds the instruction afterward, swap the two. Having the target description ahead of the image improves click accuracy for a model like Claude Opus 5.5, because the description is available before the image is processed. In request terms, the text block precedes the screenshot image in the user turn's `content` array. The guidance belongs to the computer use tool, which gives Claude mouse, keyboard and screenshot access to a desktop through the Claude API.